An operations manager with no law license has been using Claude to sort out a subpoena. Working out the dates and the scope went smoothly, but when she moved to send the requested files, Claude asked whether a lawyer had looked at it.

That pause comes from Step 9 (Hand off) of the subpoena-triage skill in Anthropic's claude-for-legal litigation-legal plugin. Before any substantive response, which means serving objections, producing documents, appearing for deposition or filing a motion to quash, the skill tells Claude to read `## Who's using this` in the plugin's CLAUDE.md. If the role there is Non-lawyer, Claude is to ask whether the user has reviewed this with an attorney and not proceed without an explicit yes. Triage, scoping and internal calendaring fall outside the gate, which explains why her earlier work went unchallenged. Only the response to the issuing authority triggers it.